**Q: I want my Python Agent SDK app to track the session's state between turns. I loop over `receive_response()`, but I seem to miss updates at the end. What's the right setup?**

First set `CLAUDE_CODE_EMIT_SESSION_STATE_EVENTS=1`. Then watch for each `SystemMessage` whose `subtype` is `session_state_changed` and read `message.data["state"]`:

```python
def handle(message):
    if isinstance(message, SystemMessage) and message.subtype == "session_state_changed":
        print(message.data["state"])
```

Feed that handler from `receive_messages()` instead of `receive_response()`. The latter stops at the `ResultMessage`, the final result message, and a `session_state_changed` message can follow that result, which accounts for the updates you're losing. The `SDKSessionStateChangedMessage` type lists the states the message can carry.